**How can I tag a build so I can spot it after a failure?**

*I looked for an idempotency option in the Claude Platform Plugins API and found none. Is there any way to mark an upload so I recognize it later?*

Use `release_notes`. No endpoint accepts an `Idempotency-Key`, but giving every build its own `release_notes` value, such as text containing a build number, lets you recognize your upload once a call has failed. Compare the stored version's value with what you sent, which matters most when runs share a key or you don't know your `api_key_id`. The default for doubt is strict: if `release_notes` is `null`, or you cannot tell for any other reason, treat the plugin or version as not yours.